Few agent tasks are finished by one capability. A workflow tends to have a discovery stage and a processing or acting stage, and each stage is best served by its own tool. Claude Platform supports this through tool combinations: several Anthropic-provided tools, designed to cooperate, go into the same `tools` array. Familiar examples include the text editor with bash for coding, and memory next to any other tools for long-running agents. None of these patterns is mandatory, and parts of different patterns can be blended to suit the job at hand.